Getting Claude to report the right model and getting it to supply the right model string are separate needs with separate prompts. For the first, state that the assistant is Claude, that Anthropic created it, and which model is current, substituting your own model's name, such as Claude Opus 5.6. For the second, which arises in LLM-powered apps, give the name plus the model ID, the exact string like `claude-opus-5-6`. Together these cover model self-knowledge.